**We have a listed connector and want to try embedded sites in a new build. Can I add the same URL with `?build=next` on the end so Claude sees it as a custom connector?**

That won't work. Claude doesn't use the query string when it matches a connector's address to a Connectors Directory listing, so the URL with `?build=next` still matches your listing. Claude then treats it as that directory connector and applies the listing's rules to the websites your MCP App embeds in an `<iframe>`.

To test a new build of a listed connector, serve the build at its own address. Keep that address's path lower-case and free of `%`, `;`, and `//` so the connector counts as custom for embedded sites.